**As an admin, if I put `minimumVersion` in our managed settings, Claude Code won't launch on older versions anymore, correct?**

Not quite. Placing `minimumVersion` in managed settings does give you an organization-wide minimum that user and project settings can't override. But that key only limits updates: auto-updates and `claude update` won't install anything below it. It doesn't block startup.

To have Claude Code refuse to start when its version falls outside a range, add two more managed settings alongside it: `requiredMinimumVersion` and `requiredMaximumVersion`.